A pottery studio's kiln scheduler, written in Go, receives Claude's reply as a list of mixed pieces. The developer must pick out the requests to book a kiln, read their arguments, and know when to stop.

A manual tool loop in the Anthropic Go SDK first compares `resp.StopReason` with `anthropic.StopReasonToolUse`. Tools run only on that stop, since any other stop can cut a tool call off; a `StopReasonPauseTurn` is handled earlier by re-sending. Every piece is a `ContentBlockUnion`, and `block.AsAny().(type)` yields its actual variant. `variant.JSON.Input.Raw()` returns the input as a raw JSON string for `json.Unmarshal`.

```go
if resp.StopReason != anthropic.StopReasonToolUse {
    break
}
for _, block := range resp.Content {
    switch variant := block.AsAny().(type) {
    case anthropic.ToolUseBlock:
        var in struct {
            Kiln int `json:"kiln"`
        }
        if err := json.Unmarshal([]byte(variant.JSON.Input.Raw()), &in); err != nil {
            log.Fatal(err)
        }
    }
}
```